**Q: I put `TMPDIR` in the `env` block of our project's `.claude/settings.json`. It used to work and now it does nothing. What happened?**

Claude Code 2.1.251 (August 28, 2026) stopped the `env` block of a project-level `.claude/settings.json` from setting these variables:

- `CLAUDE_CONFIG_DIR`
- `CLAUDE_CODE_TMPDIR`
- `TMPDIR`, `TMP`, and `TEMP`

Move the value to one of three other places: your shell, your user settings, or managed settings. In a shell, for example:

```bash
export TMPDIR=/path/to/tmp
```

The same move is needed for any of the other listed variables that your project file sets.